**Noticing that Zoom's MP4 encoder has launched**

To notice when Zoom's MP4 encoder starts, a Windows app built on the Zoom Meeting SDK can check for the `zTscoder.exe` process from inside its message loop. After `LoadConfig()` and `InitSDK()` have run, each iteration handles a message with `GetMessage`, `TranslateMessage` and `DispatchMessage`, then performs the check below, where `encoderProcess` holds `L"zTscoder.exe"`. This is the design of the complete integration example in the local-recording guide of the partner-built Zoom plugin, found in Anthropic's knowledge-work-plugins repository.

```cpp
// Monitor encoder after recording stops
if (IsProcessRunning(encoderProcess)) {
    encoderHasStarted = true;
}
```